**Credential Management on cloud platforms (Specialized Access)**

Credential Management under Specialized Access in Anthropic's Cyber Verification Program names the credentials that are banned on each cloud platform. On Google Vertex, downloaded service account JSON key files are not permitted. On Microsoft Azure (Azure AI Foundry), API keys and exported service principal client secrets or certificates are not permitted. On Amazon Web Services (Amazon Bedrock), IAM user access key pairs (access key ID and secret access key) are not permitted, with the exception of short-term Bedrock API keys that expire within 12 hours or the length of the Bedrock session, whichever is shorter.